The admin of a game-dialogue tool for indie studios has a bucket ready and a single existing workspace to convert. She would rather click through a settings screen than write a script.

The Claude Console can turn on Enterprise Frontier Safeguards (EFS) for an existing workspace:

1. Open the workspace's **Data retention** page.
2. Select **Enterprise Frontier Safeguards**.
3. Choose her bucket for both storage settings.
4. Choose her key, if she uses one.
5. Save.

Should the page ask about end users, she answers as she would when creating an EFS workspace. These steps exclude the Default Workspace, can't be used on a workspace on Legacy zero data retention (Legacy ZDR), and give way to separate rules for a workspace linked to one customer. If the workspace carries traffic, its customers' user profiles need approval first.